The message "Cannot access repository. Ensure the repository exists and the Claude GitHub App is installed" can appear on a GitHub-synced organization plugin marketplace in Claude (Team and Enterprise plans) even when the App is installed correctly and manual updates work. It shows when someone without admin-level access to the repository on GitHub tries to turn automatic sync on or off. Claude checks that access through the person's own GitHub connection, which is separate from the Claude GitHub App installation.